**What `ant apply` syncs**

`ant apply` is the `ant` CLI command that syncs version-controlled definition files for Claude Managed Agents agents and environments. Keeping both kinds of resource in such files and syncing them with this command is the recommended way to manage them. SDK calls that create the same resources, such as `client.beta.agents.create` and `client.beta.environments.create` in Ruby, are meant for situations where provisioning has to happen programmatically.

```bash
ant apply
```